`scope` is an optional field in the `auth` object of an `oauth2_jwt_bearer` credential in the Claude Tag API (beta, Claude Enterprise only). It sets the `scope` claim of the JSON Web Token (JWT) that Claude Tag signs and exchanges for an access token. Claude Tag sends the value only in the JWT. If the service doesn't read it there, the access token can have more or less access than you asked for.